Who must sign off on a decision, its date and where it currently stands are all recorded at the top of an Architecture Decision Record (ADR) written with Anthropic's Engineering plugin. The people who sign off are the Deciders, and the standing is a Status chosen from Proposed, Accepted, Deprecated or Superseded. Above these fields sits a numbered title line:

```markdown
# ADR-[number]: [Title]

**Status:** Proposed | Accepted | Deprecated | Superseded
**Date:** [Date]
**Deciders:** [Who needs to sign off]
```

This header opens the template in the plugin's `/architecture` skill, found in the anthropics/knowledge-work-plugins GitHub repository.